**Anthropic's bucket limit and cross-cloud moves**

Anthropic's limit on the number of buckets is the reason an Enterprise Frontier Safeguards (EFS) organization can't treat a move from Amazon S3 to Google Cloud Storage as an ordinary bucket change. The steps for moving workspaces to a new bucket, which are to create and connect it and then select it in each workspace, cover a new S3 bucket. For a Google Cloud Storage bucket, talk to your Anthropic account team. EFS and its customer-owned storage are in beta on Claude Platform.